**A held wait call interrupted by a user message**

A held wait call is a call to the `wait` tool that your application has left unanswered, as part of async tools in the Claude API on supporting models. If the user sends a message, stop holding. Answer the call and put the user's text last in the same message, after any late results (output for earlier calls). If a call stays running, Anthropic recommends adding a space and this text to the end of the answer's `content`:

```text
If a message from the user follows that you have not answered and it needs a tool call, make that call now. Otherwise write your reply in a response with no call, even if you can only say that the work is still running. Do not call wait in that response.
```